`items.model.inference_geo` is a read-only String in the `anthropic_beta_agents` data source, which lists Claude Managed Agents agents through the Anthropic Terraform provider (public beta). It gives the geographic region for model inference. When it is unset, requests fall through to the workspace's `default_inference_geo`.

```hcl
data "anthropic_beta_agents" "all" {}

output "first_inference_geo" {
  value = data.anthropic_beta_agents.all.items[0].model.inference_geo
}
```